Three chores sit on the checklist for each new host at a solar-panel installer: obtain a token, produce certificates, and tell Anthropic about the certificate authority (CA). The developer of its site-survey assistant would like one command to cover them.

MCP tunnels on Claude Platform (research preview) include a setup component that does so when programmatic access is used. It authenticates through Workload Identity Federation, fetches the tunnel token, generates a CA and a server certificate, and registers the CA with Anthropic. In the Docker Compose file, the `setup` service runs `init` with these arguments:

```yaml
entrypoint: ["/setup"]
command:
  - init
  - --api-url=https://api.anthropic.com
  - --output=dir:/data
  - --token-version=1
```

The `--output=dir:/data` flag sends the results to `/data`, mounted from `./data` on the host. She starts it with `docker compose run --rm setup`. The host must have an OIDC identity provider for this path.